Because its job renews credentials every hour, the maker of a greenhouse-monitoring report service expects each grower's link to Claude billing to last indefinitely. The countdown in the responses keeps shrinking anyway.

In Claude Platform OAuth (beta), a `refresh_token` lasts up to 1 year from the code exchange, and refreshing doesn't extend that. The other items in the flow are shorter-lived:

| Item | Lifetime |
| --- | --- |
| `request_uri` from the pushed authorization request (PAR) endpoint | 10 minutes, single use |
| Authorization code | 5 minutes, single use |
| `access_token` | Up to 1 hour |

These figures shouldn't be hard-coded where the response states a lifetime. The app reads `expires_in` for the access token and `refresh_token_expires_in` for the refresh token, both in seconds. The second value tells the service when to start reminding a grower that the link is nearing its end.